**Writing a Claude Code mod. For certain tool calls I want a real approval, not something that gets waved through. What goes in my `tool.check` answer?**

Include `decider: "person"` in the answer that your mod returns for the `tool.check` event. Claude Code 2.1.304 (October 19, 2026) added this field. With it set, just two things can approve the ask: the permission dialog or a host's callback. Plan for the case where nobody can be asked, because the ask is then refused, and the refusal carries your mod's reason. Write that reason so it explains clearly why the tool call was stopped.